Standing in a queue for lunch, Kofi opens the Claude app on his phone to find the session he left running on his workstation. It is a local session in the Code tab of Claude Desktop, and it isn't in the list.

The missing piece is Remote Control. A local or SSH session becomes visible on other devices once Remote Control connects it. After that, it is listed among the sessions at claude.ai/code and in the Claude apps on devices signed in to Kofi's claude.ai account.

A session gets connected in one of two ways: Kofi turns Remote Control on for that session, or it connects automatically as it starts. Back at his desk, he turns on the session's **Remote Control** switch, and the session shows up on his phone.